**Q: Before I trust `deconvolve_spatial`, what does it actually do internally, and in what order?**

`deconvolve_spatial` is the DestVI pipeline function in the spatial transcriptomics reference of the scvi-tools skill (Bio-Research plugin, anthropics/knowledge-work-plugins). It begins by subsetting the single-cell reference and the spatial data to their common genes. Where either object lacks a `"counts"` layer, it creates one by copying `X`. Next it trains `scvi.model.CondSCVI`, the reference model that DestVI requires, on the reference. It builds the spatial model from that, trains it, and retrieves the proportions:

```python
ref_model = scvi.model.CondSCVI(adata_ref, n_latent=n_latent)
ref_model.train(max_epochs=max_epochs_ref)

scvi.model.DestVI.setup_anndata(adata_spatial, layer="counts")

spatial_model = scvi.model.DestVI.from_rna_model(
    adata_spatial,
    ref_model
)
spatial_model.train(max_epochs=max_epochs_spatial)

proportions = spatial_model.get_proportions()
```

Before CondSCVI is created, `scvi.model.CondSCVI.setup_anndata` registers the reference with `layer="counts"` and `labels_key=cell_type_key`.